**Subtotal: For Shoppers**

Subtotal: For Shoppers is a plugin listed in the Claude marketplace. It connects Claude to a shopper's own purchase history, drawn from the retail accounts that the shopper links through Subtotal. Walmart, Target and Amazon are the retailers its listing names as examples. The plugin has a second job as well: it lets the shopper control which brands receive their purchases.